Boxes from a finished drug trial fill a storage room, and the clinic manager wants to shred them. She asks the study team whether she needs anyone's approval first.

The protocol should already answer that, according to the clinical trial protocol template in the clinical-trial-protocol skill of Anthropic's anthropics/healthcare repository. Section 10.1.9.2, "Study Records Retention," tells the writer to indicate whether permission is required before records are destroyed, and from whom. For a trial under an Investigational New Drug (IND) or Investigational Device Exemption (IDE) application, records should not be destroyed without the IND/IDE sponsor's agreement. The template adds that pharmaceutical companies who supply unapproved products should be consulted. If her trial ran under an IND with an unapproved product, the team would get the sponsor's agreement and consult the supplying company before anything is shredded.